**Q: An ecosystem test project in the Anthropic TypeScript SDK repo is marked with `knownFailure`. Once the bug is fixed, the project just goes green quietly, doesn't it?**

It does not. `knownFailure` is an optional field in a project's `project.json` that states why the project currently fails because of an SDK bug. While it is set, a failing step reports `XFAIL` instead of failing the run, although a failing install still fails the run.

Once the step passes, the result is `XPASS`, and that fails the run so that the field gets removed. When you use `knownFailure`, put the failing step last in `steps` so the other steps still run.